`--mcp-config` is the Claude Code CLI flag that loads MCP (Model Context Protocol) servers. It takes JSON in two forms, either as JSON files or as JSON strings, and multiple values are separated by spaces. Loading the servers defined in a single file in the current directory looks like this:

```bash
claude --mcp-config ./mcp.json
```